**Q: I assumed every image I send to Claude through Amazon Bedrock costs the same flat number of tokens. Is that right?**

No, the token count depends on the image's dimensions in pixels. Claude Academy's "Claude with Amazon Bedrock" course gives this formula:

```
tokens = ⌈width / 28⌉ × ⌈height / 28⌉
```

The ⌈ ⌉ brackets mean "round up to the next whole number", and the rounding applies to each side separately before you multiply. A 560 × 280 image counts as 20 × 10 = 200 tokens. For a 1000 × 1000 image, 1000 / 28 is about 35.7, which rounds up to 36, so the image counts as 36 × 36 = 1,296 tokens. Each image is counted this way, so a request with several images adds up their individual totals.